PaperOffice describes its Claude plugin as "Safe by design". According to its Claude marketplace listing, Claude signs in with OAuth, an authorization standard, and acts only as the user, bound by that user's existing permissions and workspace rules. The listing adds that every tool carries a label of read-only, writing, or deleting and sending, which means changes can require the user's confirmation.